**How the portfolio-rebalance-review skill decides what is connected**

Claude for Financial Advisors, a plugin from Anthropic for Claude Cowork, includes a skill called portfolio-rebalance-review. Before the review pulls any data, it has to establish which of the firm's systems can be reached. Three kinds of evidence bear on that question, and the skill ranks them.

The deciding evidence is Claude's own tools. A system counts as connected and callable when its tools appear in the tool list or come back from a `ToolSearch` run on the system's own name. In a session that offers `ToolSearch`, tools can be held back until it loads them, so the skill directs Claude to search by name for every system the review reads whose tools are not yet listed, the analytics platform included. In a session without `ToolSearch`, nothing is held back and the tool list is complete.

The advisor's word does not decide the matter. Advisors often don't remember what they connected, the skill says, so Claude is to look for each system before naming any as unconnected, and to report the result as its own finding rather than as something the advisor said.

The connector registry, queried through `ListConnectors`, does not decide it either. It can answer "No installed connectors found" while several connectors are live and working, and in some clients it renders a user-facing card instead of returning data. It can explain a gap but never establish one, and an empty result means unknown. When entries do come back, the field to read is `enabledInChat`, not `connected`. An entry with `connected: true` and `enabledInChat: false` is authenticated but switched off for this chat, and the advisor should hear that they can enable it there. A missing or `null` `connected` means unknown, not disconnected.